Enterprise Frontier Safeguards (EFS), Anthropic's Zero Data Retention offering for eligible organizations that use Claude's most capable models, is in beta. It is made available under the agreement that an organization has with Anthropic. Examples of such agreements are the Internal use only terms, the Commercial Terms of Service, and the Service Specific Terms.